Two teams at an agricultural co-op share a Kubernetes cluster, and the grain-pricing team gave its Claude Enterprise connection a custom install name. A developer on that team is adapting a log command and wants to know which parts to change.

For an MCP tunnel installed with Helm, this command filters the log of the tunnel client, the component that connects to Anthropic:

```bash
kubectl -n mcp-tunnel logs -l app.kubernetes.io/component=gateway -c tunnel-client --prefix --tail=-1 |
  grep -E "relay authenticated|at capacity"
```

It selects the pods labeled `app.kubernetes.io/component=gateway` and reads their `tunnel-client` container. An install with another install name puts that name in place of `mcp-tunnel`, which is the edit the grain-pricing team makes. After a forward proxy setup, the expected output has `relay authenticated` lines listing the route names, which show that Anthropic accepted the connect token, and no `at capacity` line.